The `/claim-chart` skill in Anthropic's claude-for-legal repository frames a civil element chart, a table mapping each element of a claim to its evidence, according to the phase of the case. At the pre-filing or pleadings phase it asks whether the complaint alleges each element with plausibility, citing *Ashcroft v. Iqbal*, 556 U.S. 662 (2009) and *Bell Atl. Corp. v. Twombly*, 550 U.S. 544 (2007). It treats any element pleaded on information and belief without factual support as a 12(b)(6) target.